**Q: After the refolds finish, how does binder-gauntlet measure whether a design looks good?**

Step 4 of binder-gauntlet, in Anthropic's life-sciences repository, does this on CPU, reading `predictions/` and `backbones/`. It has three parts.

For scoring, an ipSAE script runs over each prediction's aligned-error output; ipSAE is the interface score of Dunbrack, 2025. The ipTM and interface pLDDT values come from the predictors' own confidence files.

For pose agreement, meaning how well each refold matches the design model, the step uses DockQ or an interface RMSD between the two.

For clustering, TM-align or US-align is run all-against-all on the binders to group them into structural clusters.